Before a weekend set aside for finances, Tomasz, a freight dispatcher, wonders what paperwork to pull from his filing cabinet. He plans to have an AI test whether he and his wife can stop working in ten years, and he does not want to start with half the picture.

For stress-testing a financial plan with Claude Opus 5.5, four kinds of document are the required context: tax returns, investment account statements, Social Security benefit estimates, and a breakdown of monthly expenses. Tomasz gathers those and uploads them along with a description of his situation and his question. Fuller uploads let Claude find more connections among his taxes, his accounts and his benefit estimates. Since Claude's output is built on the documents he provides, he should go over any strategy with a qualified financial professional before he acts on it.